Killing the process is the wrong way to end a Python worker that serves a self-hosted Claude Managed Agents environment. The cleanup work, which is halting the current work item and uploading memory files that changed, happens when the asyncio task running `EnvironmentWorker.run()` is cancelled. Route both `SIGINT` and `SIGTERM` to `task.cancel`, and suppress the resulting `asyncio.CancelledError` while awaiting the task.

```python
import asyncio
import contextlib
import signal

# inside an async function; worker is an EnvironmentWorker
task = asyncio.create_task(worker.run())
loop = asyncio.get_running_loop()
loop.add_signal_handler(signal.SIGINT, task.cancel)
loop.add_signal_handler(signal.SIGTERM, task.cancel)
with contextlib.suppress(asyncio.CancelledError):
    await task
```